**Opening a mod's pane in the middle of a Claude Code turn**

Suppose a user types `/hello-tabs` while Claude is busy, expecting the mod's pane to appear, and nothing happens until Claude finishes. That delay is the default in Claude Code: commands entered during a turn are held for the end of that turn. A mod whose command should call `$.ui.open` during the turn changes the command's registration, not the open call. The setting to include in the JavaScript registration object is `immediate: true`.

```javascript
await $.command.register({
  name: 'hello-tabs',
  description: 'Open the tabs pane',
  immediate: true,
})
```